**Q: `medium` or `high`? How do I choose between these two effort levels on Claude Fable 5.2?**

Match the level to the kind of work. With Claude Fable 5.2, `medium` effort fits interactive coding, chat, and everyday knowledge work. `high` effort fits hard coding, research, agentic work, and long runs that nobody is watching.

The cost of `high` shows up in waiting time, since turns take noticeably longer to finish than they do at `medium`. As an example, a pair-programming session where a developer reads every reply lines up with `medium`, whereas a research agent left to work unattended for a long stretch lines up with `high`. Test both levels against your own evals before you commit to one.